A student making her first open-source contribution edits a file in one of the project folders of anthropics/claude-quickstarts. At the top of that file she spots a copyright notice, and she wonders whether touching such a file brings any extra duty beyond the code change itself.

It does. The legal part of the repository's development guide, CLAUDE.md, says that when files with a copyright notice are changed, those changes are added to the CHANGELOG.md file of that subdirectory. The condition is the notice: the rule is written for files that carry one. The destination is specific too, namely the CHANGELOG.md that belongs to the subdirectory where the edited file lives. Before submitting, she opens that folder's CHANGELOG.md and records what she changed.